**Instant Website by WeInc: An Overview**

Instant Website by WeInc is a plugin listed in the Claude marketplace. Starting from a sentence about a business, it produces a real website on the internet. The result is a live link that anyone can visit, as opposed to a mock-up or a code file.

The process begins with a description. The user tells Claude what the business does, Claude writes the words for the site from what was said, and, according to WeInc's listing, the site is made in about a second.

Several design elements come with the new site. Colours and fonts are suited to the kind of business, and a user who asks for a particular colour gets that colour. Photos show similar businesses. Services, prices and opening hours each have their own section, while the business's name and town appear in both the heading and the page title.

WeInc's listing also sets a limit on the content: the page shows only what the user told Claude. Gaps are not filled with made-up material, so there are no invented reviews, prices, phone numbers or opening hours.

Making a site and publishing it are separate events. A private preview appears in the chat straight away, and nothing goes public until the user says yes. After that approval, WeInc says, the site is live on its own weinc.app address in under 9 seconds, and Claude tells the user how long it took.